**Finding misuse patterns across many requests**

Catching attacks that unfold over several queries takes a view wider than a single request. Anthropic's per-request classifiers form one defense, and a second layer searches many requests for patterns of misuse. That second layer can run without Anthropic storing customer data when the data it analyzes sits entirely on customer-controlled infrastructure. The layer is named automated safety monitoring, and Enterprise Frontier Safeguards (EFS) is how Anthropic offers it on those terms.